Spend on Claude can be read through two separate Anthropic APIs, so the choice depends on what the costs will be compared with. An analyst who wants costs next to token usage calls the Usage and Cost Analytics API, which is open to Claude Console organizations as well as Claude Enterprise ones. An analyst at a Claude Enterprise organization who wants costs next to engagement and adoption figures, such as active-user summaries or connector usage, calls the Claude Enterprise Analytics API instead.